Consider a Go service that sends one Claude API request during startup and wants that request in its OpenTelemetry traces too. Since it is the first call that should be traced, the Anthropic Go SDK needs the tracer provider (the span-creating object) registered ahead of it. The startup code therefore builds the provider and registers it, for example with `otel.SetTracerProvider(provider)`, and only afterwards makes the request.

```go
provider := sdktrace.NewTracerProvider(sdktrace.WithSyncer(exporter))
defer provider.Shutdown(ctx)
otel.SetTracerProvider(provider)
// The startup request comes after this point.
```